**I'm scripting onboarding and want to add people to a workspace, tweak their membership, and drop them later. Which endpoints am I after?**

The Claude API's beta Organization endpoints have five workspace member operations spread over two paths. The collection path handles List Workspace Members and Create Workspace Member:

```
GET  /v1/organizations/workspaces/{workspace_id}/members
POST /v1/organizations/workspaces/{workspace_id}/members
```

The path ending in a user ID handles Get, Update and Delete Workspace Member:

```
GET    /v1/organizations/workspaces/{workspace_id}/members/{user_id}
POST   /v1/organizations/workspaces/{workspace_id}/members/{user_id}
DELETE /v1/organizations/workspaces/{workspace_id}/members/{user_id}
```

Your script would `POST` to the collection to add someone, `POST` to the individual path to change that membership, and send `DELETE` there to drop it.